**Q: In my app's database I planned a single boolean, `running`, for each Claude Managed Agents session. Is that enough?**

A boolean is too coarse. Sessions in Claude Managed Agents have a lifecycle with status transitions, and that lifecycle includes both an idle state and a terminated state. A yes-or-no column has no room to tell those apart, so store the status itself.

There are also rules for resuming a session. If your app offers a "continue" button, base its logic on those rules and not on a guess from your own flag. The Sessions page of the Managed Agents docs on platform.claude.com sets out the transitions, the meaning of idle and terminated, and the resume rules.